**The refresh token is gone, but the connection still has one**

A bug in a meeting-notes app overwrote the stored refresh token for a consulting firm. The developer reasons that with no token on hand, the firm can simply click approve again. The app bills Claude usage to the firm through Linked billing in Claude Platform OAuth, currently in beta.

What counts is what the customer approved, not what the app still holds. An active connection has a refresh token if the customer approved the `offline_access` scope, and the firm did. For a connection like that, even when the refresh token is lost, linking again takes two moves in order: unlink the customer, then have them approve again.

Approving again without an unlink is the route for active connections that have no refresh token. Billing through the firm's connection stops from the unlink until the new code exchange succeeds.